**New to this, sorry. Since the S&P Global plugin sits in an Anthropic GitHub repo, Anthropic owns the copyright on it, correct?**

No. The S&P Global plugin is partner-built, and its copyright holder is Kensho Technologies, LLC, even though the files are kept in Anthropic's anthropics/financial-services repository. The notice in the plugin's README reads: "Copyright 2026-present Kensho Technologies, LLC." The word "present" has a defined meaning there. Rather than naming a fixed end year, the notice says the present date is determined by the timestamp of the most recent commit in the repository. To find where the copyright range ends, check when the latest commit was made. The plugin itself is licensed under the Apache 2.0 License.